Two lawyers compare notes on the employment-legal plugin from Anthropic's claude-for-legal repository. One is asked "Which matter is this for?" when she starts investigation work, while her colleague at a manufacturer never sees the question. She wonders whether her setup is broken.

A setting explains the difference. The plugin's internal-investigation skill tells Claude to check `## Matter workspaces` in the practice-level CLAUDE.md, the plugin's configuration file. If `Enabled` is `✗`, which is the default for in-house users, Claude uses practice-level context and the matter machinery stays invisible. That matches her colleague's experience.

If workspaces are enabled and no matter is active, Claude asks which matter applies. She can answer in either of two ways. She can run:

```
/employment-legal:matter-workspace switch <slug>
```

Or she can say `practice-level`.